Seeing what is underway and steering it call for a different place than talking it over, and Anthropic's proactive work agent provides one for each. Discussion with Claude happens in channels. Tracking happens in a to-do list that the user and Claude share, which gathers every active, saved, and past task. In Claude Duet, that shared list is found in the Tasks tab.